Collecting a full day of Claude Code records for a company with many users can take several calls. Begin with one request to the Claude Code Analytics API, optionally setting the page size with `limit`. After each response, check `has_more`: `true` means copying `next_page` into the `page` parameter and calling again, while `false` means the loop is finished. This scheme is the API's cursor-based pagination.